**Q: Our team already has agents writing a lot of our code, and I'm curious whether they could handle testing work too. What does the mabl MCP server actually say it lets them do?**

According to its listing in the Claude marketplace, the mabl MCP server lets you and your coding agents author, coordinate, execute and maintain automated end-to-end test suites. It names two further activities: analyzing failures and generating custom reporting. The listing adds that this happens "with all evidence retained for auditability." The stated scope therefore runs from writing a suite through executing it and keeping it up to date, and it covers both human users and their coding agents. These capabilities are the listing's description of the mabl plugin.